Three operations are offered by the Admin API for project tags, which Anthropic announced in beta on Dec 10, 2026 for eligible Claude Enterprise organizations: listing tag keys, adding values to a key, and setting tags on a project. A tag key is a reporting category like cost code. After tags are set, the organization's Claude Enterprise usage and cost reports group by those tags.